**Matching model size to the kind of work being delegated**

Research in a Claude Managed Agents (beta) multiagent session contains two kinds of labor. One is planning the inquiry, checking what comes back and writing the synthesis. The other is searching, reading and extracting, which consumes many input tokens and calls for little hard reasoning. Most delegated research falls into the second kind, so running it on a large model is a poor use of that model's tokens.

The setup is built in two ordered steps, and the first ignores model size entirely. The coordinator, the agent that delegates, receives a roster whose only entry is `{"type": "self"}`. That entry lets it hand self-contained sub-tasks to copies of itself and then combine their reports. Every copy has the coordinator's model, system prompt and tools, and lacks just one ability: it cannot delegate further. A coordinator on `claude-opus-5-6` therefore sends all of its delegated reading to `claude-opus-5-6` copies.

Step two moves that reading elsewhere. The developer creates a second agent on a smaller current-generation model and adds it to the roster:

| Delegated work | Worker model |
|---|---|
| Ordinary searching, reading and extraction | Claude Haiku 5.5 |
| Work that needs more judgment | Claude Sonnet 5.6 |

Whichever model is chosen, the worker gets a narrow `system` prompt and only the tools its task requires. A worker that collects release dates from vendor pages, for instance, needs web search and fetch plus an instruction to report each date with its source URL.

After step two the small model does the bulk reading, and the large model's tokens go to planning, checking and synthesis.